Living Documents are the third part of the Complete Project Package produced by Skill 8 (Integration and Synthesis) in the Bio-Research plugin's scientific-problem-selection skill. There are four, each with its own occasion for use. The decision tree is to be updated regularly, the risk assessment reviewed quarterly, the adversity playbook consulted in a crisis, and the parameter strategy revisited if the researcher is stuck.